Deleting a Zoom Rooms location through the Zoom API might be expected to call for a scope containing `delete`, but none is listed for it among Zoom's granular OAuth scopes. As recorded in the Zoom plugin's `granular-scopes.md` file, "Delete a location" shares its scopes with "Add a location". Both endpoints use the write scope, either `zoom_rooms:write:location:admin` or `zoom_rooms:write:location:master`.